**Q: The browser shows `ERR_BLOCKED_BY_CLIENT` on my Zoom Team Chat app. I assume that means my server failed and I should be reading backend logs?**

That assumption is premature. The Team Chat troubleshooting guide in the partner-built Zoom plugin (anthropics/knowledge-work-plugins) gives a browser-side cause for `ERR_BLOCKED_BY_CLIENT`: a browser extension, ad blocker or privacy filter blocked the request.

It recommends two checks. Test the page in Incognito, or with extensions disabled for your host. Also confirm the backend route with `curl`, which makes the request outside the browser, before treating the error as a server failure.